**`attested_at` and `comment`**

`attested_at` and `comment` are two fields of the `attestation` object in Claude Compliance API Security posture results. `attested_at` is an RFC 3339 timestamp in UTC giving the moment the attestation was made. `comment` holds the note saved with it, at most 2,000 characters long. A `null` `comment` has two meanings: either no note was saved, or the response's top-level `comments_status` is something other than `available`.